A Compliance Access Key scoped to `read:compliance_org_data` can read a Plugin's version in a Claude Enterprise organization, but only for as long as the Compliance API is enabled. An Admin API key is the other way in, and either `read:plugins` or `read:org_audit` is a sufficient scope for it. Those three scopes, across those two key types, are the accepted credentials for the Plugins API endpoint Get Plugin Version, which retrieves one version of a Plugin.